**`func_name` and `func_params` in `handle_tool_use`**

`handle_tool_use` takes two values from the `tool_use` block with which Claude requests a tool: `func_name` comes from `tool_use.name`, and `func_params` from `tool_use.input`. In Anthropic's Python customer support chatbot for the Claude API, the method unpacks the parameters into `get_quote` and formats the premium with two decimals. Only `get_quote` is recognized; a different name raises an exception.

```python
def handle_tool_use(self, func_name, func_params):
    if func_name == "get_quote":
        premium = get_quote(**func_params)
        return f"Quote generated: ${premium:.2f} per month"

    raise Exception("An unexpected tool was used")
```